Cache write rates cover writing a prompt prefix to Claude's 5-minute or 1-hour prompt cache. In USD per million tokens (5-minute / 1-hour), they are:

- Claude Fable 5.2 and Mythos 5.2: $10 / $16
- Claude Fable 5.1, Mythos 5.1, Fable 5 and Mythos 5: $12.50 / $20
- Claude Opus 5.6 and 5.5: $5 / $8
- Claude Opus 5, 4.8, 4.7, 4.6 and 4.5: $6.25 / $10
- Claude Opus 4.1 and 4: $18.75 / $30
- Claude Sonnet 5.6, 5.5 and 5: $2.50 / $4
- Claude Sonnet 4.6, 4.5 and 4: $3.75 / $6